Automatic caching has a fallback for Claude Messages API requests whose last block cannot hold a cache breakpoint. Normally the top-level `cache_control` field results in a breakpoint at the end of the prompt. When the final block is not an eligible target, the system silently steps backward until it reaches the nearest block that is. Should no eligible block exist in the request, caching is skipped.